An operations manager at a small agency keeps the list of tools his media buyers may install. One buyer wants an add-on for Facebook and Instagram advertising, and the manager asks two things: where it sits in the catalog and whether anyone has confirmed who built it.

The add-on is Meta Ads Skills - Automations.app, a plugin in the Claude marketplace made by Automations.app. Its listing places it under two categories, Marketing and APIs. Its developer tier is Verified. In the marketplace's words, "Verified plugins come from developers whose identity Anthropic has verified." The label therefore speaks to the developer's identity. The manager can record in his list that Automations.app is the maker, that the tier is Verified, and that the categories are Marketing and APIs.